# Annotated example: laying out a `tools` array for Claude's tool search

A developer-operations assistant on the Claude Messages API has about 800 tools. This excerpt of its `tools` array shows the three kinds of entry that a tool search setup contains.

```json
[
  {
    "type": "tool_search_tool_regex_20251119",
    "name": "tool_search_tool_regex"
  },
  {
    "name": "slack_post_message",
    "description": "Send or post a message to a Slack channel",
    "input_schema": { "type": "object" }
  },
  {
    "name": "github_merge_pull_request",
    "description": "Merge a GitHub pull request (PR)",
    "input_schema": { "type": "object" },
    "defer_loading": true
  }
]
```

**The search tool** comes without `defer_loading`.

**`slack_post_message`** is non-deferred because the assistant calls it constantly. The guideline is to give this treatment to your 3–5 most frequently used tools.

**`github_merge_pull_request`** is deferred, so its definition loads only after a search discovers it. The assistant's roughly 800 deferred entries are far below the ceiling of 10,000 tools with `defer_loading: true` per request.

**Names and descriptions** are written to be found. Each name begins with its service, so a single search for `github_` matches the whole GitHub group. The descriptions include the words users say, such as "send", "post" and "PR".

**The cache breakpoint** has one forbidden location. If this application uses prompt caching, `cache_control` can go on `slack_post_message`, which is non-deferred. Adding it to `github_merge_pull_request` would make the API answer with a 400 error, since a deferred tool cannot carry `cache_control`.